**Q: I believed `anthropic-version` was mandatory on every Claude API request. Do I have to send it when fetching a federation rule?**

On the Get Federation Rule endpoint, `GET /v1/organizations/federation_rules/{federation_rule_id}`, the `anthropic-version` header is an optional string. You are not required to include it to retrieve a workload identity federation rule.

If you do send it, this example request shows it set to `2026-10-21`:

```bash
curl https://api.anthropic.com/v1/organizations/federation_rules/$FEDERATION_RULE_ID \
    -H 'anthropic-version: 2026-10-21' \
    -H "Authorization: Bearer $ANTHROPIC_API_KEY"
```

Authentication is the part you can't skip. The bearer value has to be an OAuth access token with the `org:admin` scope, and Admin API keys are not accepted.